Before any tool runs, Claude has to make sense of what a Claude API application has offered it. A developer helps by explaining thoroughly when each tool applies and how to use it, by choosing a precise label like `get_current_weather` over a vague `weather`, and by leaving out tools that the task doesn't need, as an excess can confuse the model. These correspond to three recommended practices: detailed descriptions, specific tool names, and a limited, focused number of tools.